`workspace_id`, the `anthropic-workspace-id` header, and a key's scope each determine the workspace for a Messages API request on Claude Platform, depending on the credential. `workspace_id` is set in the federation token exchange when a federation rule covers more than one workspace. The `anthropic-workspace-id` header picks the workspace for a credential that is valid for more than one. A Developer API key for one workspace gets its workspace from the key's scope. Platforms offering Enterprise Frontier Safeguards (EFS) use these to reach the right workspace.